DNS rebinding attacks against a Model Context Protocol (MCP) server bound to localhost are blocked by checking each request's `Host` and `Origin` headers. With Express and v2 of the MCP TypeScript SDK, those checks, together with the `express.json()` body parser, are set up by `createMcpExpressApp()` from `@modelcontextprotocol/express`. Binding to `0.0.0.0`, meaning all interfaces, calls for listing the served hostnames explicitly.

```typescript
// Localhost bind: express.json() plus Host/Origin checks
createMcpExpressApp();

// All interfaces: name the hosts served
createMcpExpressApp({ host: "0.0.0.0", allowedHosts: ["mcp.example.com"] });
```